**Tool search tool: the non-deferred requirement**

One rule of Claude Platform's tool search tool limits the use of `defer_loading: true`, the flag that holds a tool back until it is discovered. At least one tool in the request must go without it. Normally the tool search tool itself fills that role, and it should never carry the flag. What a Claude 4.5 or later model initially has in context is the tool search tool together with any other non-deferred tools.